# How to run the content policy enforcement cookbook

The content policy enforcement cookbook lives in `capabilities/content_moderation` of Anthropic's claude-cookbooks repository on GitHub. It shows a moderation pipeline in which Claude compiles a written policy into rules and extracts typed fields from each submission, while a plain-Python rule engine decides the verdict. Its labeled samples cover three domains: ad creatives, product listings, and user comments and reviews.

**1. Install the dependencies.** From the root of the repository, run:

```bash
uv sync --all-extras
```

For a standalone setup, install two packages with pip instead:

```bash
pip install anthropic python-dotenv
```

**2. Run the evaluation script.** Change into `capabilities/content_moderation/` and run:

```bash
python evaluation/run_eval.py
```

This command performs the full evaluation, sending all 22 labeled samples through the whole pipeline.

**3. Run the notebook if you want the walkthrough.** The notebook, `guide.ipynb`, has an evaluation cell of its own, and that cell does less than the script unless told otherwise. By default it evaluates 2 samples per domain, a limit meant to keep the run cheap. To get the full table from the notebook, set `RUN_FULL_EVAL=1`.

**4. Allow for time and cost.** The cookbook's README puts a default notebook run at about 10 to 15 minutes and its cost on the order of a dollar. Those estimates describe the default run with the reduced evaluation cell. The notebook is also committed fully executed, so its outputs can be read without running anything.